**For a nightly Claude Managed Agents job, who sends the first message each time it fires? I can't see where my session loop fits.**

Your code has no per-run kickoff to send, so it needs no session loop at runtime. A scheduled agent uses a deployment, which carries both the schedule and the kickoff and is created during setup. There are two ways to create it:

- **With `ant apply`:** write `deployments/<name>.md` and add it to the same command as the agent and environment files.
- **With the SDK:** once the agent and environment IDs exist, call `deployments.create()` with `schedule`, `initial_events` and `async_tools`.

```sh
ant apply agents/nightly.md environments/nightly.yaml deployments/nightly.md
```

Deployments are newer than the rest of Managed Agents, so confirm that your installed CLI or SDK exposes them.